Hours into a long chat about a kitchen renovation, a contractor notices that the AI has lost the measurements he gave at the start. The next morning he opens a new session and it recalls nothing of yesterday's plan. No warning appeared either time.

The Claude Academy course "AI capabilities and limitations" explains both symptoms under Working Memory. A model's working memory is its context window: everything it can pay attention to right now, and nothing else. The course describes the window as a hard-edged limit. Content can quietly fall off the edge, which matches the vanished measurements. A fresh session doesn't remember the last one, which matches the blank start in the morning. The course adds that attention isn't uniform across a long document. Two lessons cover this property.